**Beta badge, Beta token and a missing Connect tokens section**

A **Beta** badge on a compromised tunnel's page changes the order of work in Claude Enterprise: the response for a research preview tunnel is done before the regular MCP tunnel compromise response. A **Beta token** on the page has the same effect, as does the absence of a **Connect tokens** section. There is one exception. If the research preview steps are what directed the team to the compromise response, the team skips them and carries on.